**Blocking impersonation and permission grants from sessions**

Granting permissions is itself a right to withhold: an identity usable by a Claude Code self-hosted session should not be able to assign any role or permission in the relevant cloud projects, accounts, Kubernetes clusters, or secret managers. Nor should it mint credentials for, impersonate, assume, or launch workloads as the identity of the orchestrator or of the proxy's VM, or hand those abilities to someone else. These limits are part of protecting the self-hosted Agent Proxy (public beta).